**How to exempt the MCP tunnel client while keeping Tenant Restrictions**

This procedure is for a Claude Enterprise organization whose forward proxy intercepts TLS, that uses Tenant Restrictions (network-level access control for Claude), and that has decided to leave the MCP tunnel client's traffic uninspected. The tunnel client, `tunnel-client`, is the component of the tunnel stack that keeps long-lived runtime connections to Anthropic on TCP 443.

1. **Allow the tunnel client's destinations.** They are `elm.relay.anthropic.com` and `maple.relay.anthropic.com`. If your network filters by hostname, list both, and watch for Anthropic's notice before it adds another. Where wildcards are available, `*.relay.anthropic.com` can stand in for the pair, and an added hostname then requires no firewall change.

2. **Exempt those two hostnames from interception.** Name `elm.relay.anthropic.com` and `maple.relay.anthropic.com` in the exemption.

3. **Limit who gets the exemption.** Apply it only to the egress addresses of the tunnel stack. With that scope, inspection and Tenant Restrictions continue to cover every other machine.

4. **Leave `api.anthropic.com` intercepted.** With Tenant Restrictions in use, this hostname stays under interception, whichever way you treat the tunnel client.

5. **Check the Tenant Restrictions list.** The organization that owns the tunnel must be on it.

6. **Confirm header handling.** The forward proxy passes `anthropic-beta` unchanged in the requests that the setup component (`setup`) sends to `api.anthropic.com`, and it does not log the `Authorization` header.